**Q: Honest worry before launch: could a customer get refunded over a weekend when no approver is around? The agent always asks first.**

Yes, that can happen. Asking first and waiting for the answer are different things in Claude Managed Agents (beta) when async tools are in use. The agent calls its tools from scripts, and it can carry on working while its approval request sits unanswered. If nothing else is holding the refund back, the money can leave before anyone has replied.

Close the gap at the refund itself. Either set `always_ask` on the tool that issues the refund, or make your code that pays it out check for the approval first. If the refund tool is a custom tool, hold its call in your client until you allow it.